A new hire inherits an old analysis script that stopped working after the lab upgraded its packages, and the failure is at the line that prepares the data. The environment reference in the scvi-tools skill of Anthropic's Bio-Research plugin explains the likely reason: the scvi-tools 1.x release introduced breaking changes, and the 0.x API is deprecated.

Three operations changed. Data setup moved from `scvi.data.setup_anndata(adata, ...)` to `scvi.model.SCVI.setup_anndata(adata, ...)`. Viewing the setup moved from `scvi.data.view_anndata_setup(adata)` to `scvi.model.SCVI.view_anndata_setup(adata)`. Registering data with `scvi.data.register_tensor_from_anndata(...)` is now built into `setup_anndata`.

The migration of the setup call looks like this:

```python
# OLD (0.x) - DEPRECATED
import scvi
scvi.data.setup_anndata(adata, layer="counts", batch_key="batch")
model = scvi.model.SCVI(adata)

# NEW (1.x) - CURRENT
import scvi
scvi.model.SCVI.setup_anndata(adata, layer="counts", batch_key="batch")
model = scvi.model.SCVI(adata)
```

The line that creates the model is identical in both versions.